Kwame is wiring up checkboxes in a document generator. Claude asked which sections to include, the user ticked both "Introduction" and "Conclusion", and Kwame has to report two selections for a single question.

The Claude Agent SDK marks such questions in an `AskUserQuestion` call, the tool Claude uses to ask for direction, with `multiSelect: true`. For these, the value in the returned `answers` object can take either of two forms: an array of labels, or the labels joined into one string with `", "`.

As an array:

```json
{
  "Which sections should I include?": ["Introduction", "Conclusion"]
}
```

As a joined string:

```json
{
  "Which sections should I include?": "Introduction, Conclusion"
}
```

Either object goes under `answers` in the updated input that Kwame's `canUseTool` callback returns. The key is still the question's full text, and the original `questions` array must be returned alongside it.